**My script only reports which repos a Claude Tag Bundle has. A teammate says any Anthropic key will do. What do I really have to set up?**

It takes an Enterprise Admin API key, placed in the `ANTHROPIC_API_KEY` environment variable. Scopes decide what that key can do with a Bundle's repository lists:

- `read:claude_tag` lets it read the lists, which is what your report does.
- `write:claude_tag` lets it change them, if the script later adds or removes repositories.

You also need the Bundle's ID, which starts with `capp_`, for example `capp_011CZkZjLP1cWxj5EtMmdgbq`. Both items come in addition to the general Claude Tag API prerequisites. The API itself is in beta and open to Claude Enterprise organizations only.